The "Unexpected key(s) in SKILL.md frontmatter" error means that a skill's frontmatter includes a field the Agent Skills spec doesn't allow. It arises when packaging with `package_skill.py` or uploading to claude.ai or the Skills API. With the Claude Code field `argument-hint` present, the message reads:

```
Unexpected key(s) in SKILL.md frontmatter: argument-hint. Allowed properties are: allowed-tools, compatibility, description, license, metadata, name
```

This is a hard error, so the operation fails and the extra field is not ignored. Restricting the frontmatter to the six listed properties avoids it.